A translation bureau's glossary lookups from Claude are failing. The developer runs a diagnostic on the Docker host, sees it pass, and nearly crosses "connection to Anthropic" off the list.

That would be too early. The tunnel client's connection to Anthropic is the first point to check when a request through a Claude Enterprise MCP tunnel fails, and the method depends on the deployment.

On Docker Compose, run the `doctor` command given in the troubleshooting for "The tunnel client never connects", then follow the case for its result. This holds even when the result is a pass.

On Helm, check that each pod is Ready, which takes at least one connection.

The TLS handshake and the proxy's routing to the MCP server come next, in that order. For a research preview tunnel, these steps apply only on release 3.0.0 or later.